Hana builds a desktop chat app that connects to Model Context Protocol (MCP) servers. When a user agrees to open a server's sign-in link, her app displays "Account connected", even though some users close the browser tab without signing in.

She is misreading the response in URL mode elicitation, the MCP feature through which a server sends a user to an external page. Under SEP-1036 (created 2025-07-22), the result's `action` is `"accept"`, `"decline"` or `"cancel"`, the same three-action model as form elicitation:

```json
{
  "jsonrpc": "2.0",
  "id": 3,
  "result": {
    "action": "accept"
  }
}
```

An `"accept"` means only that the user consented to the interaction. The interaction happens out of band, and the client does not know the outcome unless the server sends a completion notification. Hana's app should not announce success on consent alone. SEP-1036 is a Final historical record, and the current MCP specification is authoritative.